Suppose a coding agent has a build and a test run going as async tools on the Claude Messages API, each answered with a `tool_result` whose `status` is `"running"`. The build's result arrives first, and Claude tells the user about it without calling any tool, although the tests are unfinished. The same can happen when Claude replies to a question from the user. This is normal behavior and does not signal that the work is over. Claude has ended its turn, and the response shows `stop_reason` `end_turn`.